**Reading an organization's security controls over HTTP**

*Our security team wants the Security posture results in a script instead of on a screen. Does Anthropic have an API route for that, and will it list every control?*

Yes, the Compliance API has one, on `https://api.anthropic.com`:

```
GET /v1/compliance/organizations/{organization_id}/security_posture
```

It will not list every control. The response has an entry for most of the organization's security controls, so your script shouldn't treat it as a complete inventory. The controls are evaluated at the time of the request, which means that each call gives you current results, and the `evaluated_at` field in the response records when the evaluation happened. To call it, you need the Compliance API enabled and a Compliance Access Key that covers the organization, with the `read:compliance_org_data` or `read:org_audit` scope.